# Choosing a renderer for Zoom Video SDK video on Linux

The Zoom plugin, a partner-built Claude plugin in Anthropic's knowledge-work-plugins repository, includes a guide to raw data in the Linux Zoom Video SDK. According to that guide, the Linux SDK has no Canvas API, the built-in rendering that the SDK offers on Windows and macOS. The Raw Data Pipe, which delivers uncompressed YUV420 frames to the app, is the only rendering option. The developer picks a framework (Qt, GTK, SDL2 or OpenGL) and draws the frames manually, and most UIs need the YUV data converted to RGB.

**First decision: the conversion method.** The guide ranks four methods.

| Method | Performance | Complexity |
|---|---|---|
| Manual CPU | Slowest | Simple |
| libyuv (SIMD) | Fast | Simple |
| SDL2 YUV texture | Very Fast | Simple |
| OpenGL shader | Fastest | Complex |

Only the fastest method, the OpenGL shader, is rated complex.

**Second decision: the kind of app.**

- A simple app should use libyuv.
- A cross-platform app should use Qt together with libyuv.
- A performance-critical app should use SDL2 or OpenGL.

**Cross-check against the guide's summary.** The closing table rates Qt integration as recommended and GTK integration as supported. It labels SDL2 "Best performance" and OpenGL "Maximum performance". The same table lists virtual devices as the means for custom media injection, which concerns sending an app's own media into a session instead of displaying received video.

A performance-critical project therefore chooses between a very fast, simple method in SDL2 and the fastest, complex method in OpenGL.